`estimated_cost` appears in each per-model entry of the `model_breakdown` array in a Claude Code Analytics API record. Its `amount` is the estimated cost for that model, expressed in cents USD and not in dollars. Its `currency` is the currency code, which is always `USD`. The object below therefore represents $1.13.

```json
"estimated_cost": {
  "currency": "USD",
  "amount": 113
}
```